**Getting Claude to report where it found information in a PDF**

To have Claude keep track of where in a PDF it finds information, and to receive that tracking back as citation data in the response, a developer using Claude with Amazon Bedrock changes just one thing in the request. The Python dictionary describing the document gains one extra entry next to `format`, `name` and `source`. That entry is the `citations` key, set to a dictionary whose `enabled` value is `True`:

```python
"citations": {"enabled": True}
```